**What does the contact-actions skill in the Common Room plugin actually do?**

It turns a group of contacts into an action. The skill belongs to the partner-built Common Room plugin in the anthropics/knowledge-work-plugins repository, and it works on named contacts, a segment, a filter, or everyone showing a particular signal. It builds the audience, cleans it, previews it, and then does one of three things: enrolls the contacts in a sequence or Salesforce campaign, adds them to a call list, or exports them to the CRM. Results are reported for every contact. The skill also covers looking back, so a seller can use it to check how earlier runs went.